**New to this, so checking: in the React `ScreenShare` component from the Zoom plugin's Video SDK for Web guide, it looks like the canvas for sharing is made on the fly instead of being in the JSX. Am I reading that right?**

You are. The `startShare` function creates a canvas with `document.createElement('canvas')`, passes it to `stream.startShareScreen(canvas)` and then sets the `isSharing` state to true, all within a `try` block that logs failures.

```typescript
const canvas = document.createElement('canvas');
await stream.startShareScreen(canvas);
setIsSharing(true);
```

Stopping goes through `stopShare`, which awaits `stream.stopShareScreen()` and sets `isSharing` to false. The component also resets `isSharing` to false when the `passively-stop-share` event fires, which happens when the local user is forced to stop sharing. Since `isSharing` picks the button to display, "Stop Sharing" gives way to "Share Screen" in both cases.